App Attest covers apps built for iOS and macOS that call Claude. An app that authenticates to the Claude API this way can reach two things, Messages and token counting, and it does so within one workspace of your organization. The app calls Claude directly from the device using a short-lived access token, with no key for you to create, copy or rotate.